**Q: My script asks the Claude for Government Compliance API for 90 days of activity. There's no error, but the older events are missing. Bug?**

It's expected behavior. Claude for Government release 2026.10.14.1 changed the Compliance API to return only the most recent 30 days of activity. A request that reaches further back still succeeds, but it returns only events from the last 30 days. A successful response therefore doesn't show that the whole range you asked for was covered. Your 90-day request gives you the latest 30 days, so update any code that assumes the full range came back.